Noah supports Claude Code for an e-commerce engineering group. His dashboard shows that tool calls fail every afternoon, but it gives neither the arguments nor the actual error message, so he asks developers for screenshots.

`OTEL_LOG_TOOL_DETAILS` fills in the detail. With the value `1`, Claude Code includes tool input arguments, MCP server names, user-authored workflow names, and raw tool error strings in OpenTelemetry traces and logs.

```bash
export OTEL_LOG_TOOL_DETAILS="1"
claude
```

Unset and `0` behave differently. Third-party plugin and skill names can appear when the variable is unset, and `0` hides them. Some span attributes, such as `tool_name`, carry MCP server and tool names either way. Claude Code ignores the variable in project and local settings except for off values, so Noah cannot enable it by committing `1` to a repository's settings.